Two deployments of a museum audio-guide assistant share one codebase, but they use different models and surfaces, and nobody can say whether both react the same way to an edited chat history. The code never states what should happen.

On Claude API models with preserved thinking, such as Claude Fable 5.2 and Claude Haiku 5.5, a replayed `thinking` block is checked against the `system` prompt, `tools` and messages that originally came before it. The `prefix_mismatch_behavior` field controls the result of a mismatch, and its default differs by model and by surface. With no value, the API may merely record the check without applying it.

The fix is to send an explicit value in both deployments, under the header that enables the field: `"error"` to fail the request, or `"drop_block"` as a stopgap. `"error"` stays out of production while any measured cause remains unfixed.